**I turned on thinking for Claude Opus 5.5 with `computer_toolset_20260801`, hoping to learn why it picked a click position, but I see no reasoning text. Did I break something?**

Nothing is broken. The models that support the computer toolset, Claude Opus 5.5 among them, omit thinking text by default. To get it, add this setting to the thinking configuration:

```json
"display": "summarized"
```

The response then includes summarized thinking, which helps you follow the model's reasoning and spot potential problems. That's useful for your case, because coordinate accuracy is a known limitation of the computer use tool: Claude might make mistakes or hallucinate when it outputs specific coordinates for an action. Reading the summary alongside your action logs helps you understand how a bad click came about.